**Q: Every colleague who tries the policy lookup in the Claude for Nonprofits plugin gets asked where our AI policy is stored. Can I answer that once for everybody?**

An Owner of your Claude organization can. Normally, the first time a person uses the plugin's AI use policy lookup skill, Claude asks for the document's location, and the person points to it through a connector or drops it into the chat. To spare staff that step, go to Organization settings > Organization and access > Organization instructions and add a line naming the document and its place, such as:

```
Our AI use policy is the document called AI use policy in the shared Policies folder
```

Swap in your own document title and folder.